**`claude-opus-5-6` and the one-letter answer**

`claude-opus-5-6` doesn't accept a prefill (a closing `assistant` message that the developer writes), so a single-letter multiple-choice answer is obtained through the system prompt. It tells Claude to reason in its thinking and to reply with the letter alone, in plain text. Thinking tokens are counted against `max_tokens` (`maxTokens` in Java and PHP, `MaxTokens` in C# and Go), which is why this Python Messages API call uses `1024`, not `1`.

```python
message = anthropic.Anthropic().messages.create(
    model="claude-opus-5-6",
    max_tokens=1024,
    system="Answer with only the letter of the correct option. Work it out in your thinking first. The reply is plain text with no Markdown and holds nothing but the answer.",
    messages=[
        {
            "role": "user",
            "content": "What is Latin for ant? (A) Apoidea, (B) Rhopalocera, (C) Formicidae",
        }
    ],
)
```